**How long to wait after upgrading GKE**

No fixed waiting period separates the cluster upgrade from the rest of the migration. The signal to proceed is an error-free listing of sandboxes, claims, templates and warm pools through the new API, and you continue as soon as you get one. For self-hosted Claude Managed Agents moving to Agent Sandbox `v1beta1`, this command gives that signal:

```bash
kubectl -n cma get sandboxes.v1beta1.agents.x-k8s.io,sandboxclaims.v1beta1.extensions.agents.x-k8s.io,sandboxtemplates.v1beta1.extensions.agents.x-k8s.io,sandboxwarmpools.v1beta1.extensions.agents.x-k8s.io
```

Run it again if the first few minutes produce a `conversion webhook` error.